To see a competitor's active ads, sorted by most impressions and limited to five, a QuickDesign CLI user runs:

```bash
quickdesign spy brand-ads <brand-id> --status active --sort most_impressions --limit 5
```

Searching for a brand by name, with pretty-printed output, looks like `quickdesign spy brands --search "<name>" --human`. Both commands belong to Spy Brands, the @quickdesign/cli feature for querying the competitor ad library, which also reports cross-brand winners and this-week trends alongside per-brand ads.